**The text editor tool's built-in schema**

The Claude API text editor tool (`str_replace_based_edit_tool`) is implemented as a schema-less tool. An input schema describes the parameters that a tool accepts, and for other tools the developer supplies one. Here the schema is built into Claude's model, so the definition in a Messages API request can be as short as this one for Claude 4 and later models:

```json
{"type": "text_editor_20250728", "name": "str_replace_based_edit_tool"}
```

The built-in schema can't be modified. The developer still writes the code that carries out the `view`, `str_replace`, `create` and `insert` commands.